Ingrid, a construction project manager, has been leaving her laptop open overnight because she assumes her scheduled morning summary needs the machine awake. She would prefer to shut the lid and read the result on her phone on the way to the site.

She can close it. Scheduled briefings in Cowork, the workspace in Claude that pulls from connected tools such as Slack, Notion and dashboards, run remotely by default. They run on Anthropic's servers as remote sessions, so the briefing is ready even while her laptop is closed. It also follows her across desktop, web and mobile.

The availability of remote sessions depends on the plan, so Ingrid should check hers first. With remote sessions available, she can read the briefing on mobile and return to it later in Claude Desktop.